A solutions architect at a retail chain has to fill in a feature grid comparing Claude models and wonders whether some rows will be missing for certain models. In the Anthropic Terraform provider, the `anthropic_models` data source gives every item a `capabilities` object, which maps capability names to their support details. Keys are always present for all known capabilities, so each model has an entry in every row of his grid.

The eleven keys are `async_tools`, `batch`, `citations`, `code_execution`, `context_management`, `effort`, `image_input`, `pdf_input`, `server_tools`, `structured_outputs` and `thinking`.

Because a key is there regardless, its presence does not show that a model has the feature. The answer is inside the nested object. Under `batch`, for instance, a Boolean named `supported` says whether the model supports that capability.